An advisor switch, meaning a new advisor `model` partway through a Claude Messages API conversation, has two consequences for the beta advisor tool that the executor model consults. Your code should be ready for both plaintext `advisor_result` and encrypted `advisor_redacted_result` content. The change also edits `tools`, and that calls for extra care if the conversation has thinking blocks. In Python:

```python
tools = [{"type": "advisor_20260301", "name": "advisor", "model": "claude-opus-5-6"}]  # encrypted
# later in the conversation
tools = [{"type": "advisor_20260301", "name": "advisor", "model": "claude-opus-4-8"}]  # plaintext
```